Lucas, a history teacher, subscribes to Claude Pro and has never paid for anything beyond the subscription. A colleague told him he could prepay for extra use at a discount before exam season, and he wants to know whether he has to set anything up first.

He does. The discounted prepayment is a Claude usage bundle, and usage credits must be enabled before bundles can be purchased. Usage credits are what cover Claude use after a plan's included limits are exceeded, and a bundle is an advance purchase of them.

For Pro, Max and Ultra, the Claude Help Center guide "Manage usage credits for paid Claude plans" covers the setup. Team customers follow "Manage usage credits for Team and seat-based Enterprise plans." After enabling usage credits, Lucas can go to Settings > Usage, click "Buy usage" and choose a bundle.